# Troubleshooting: a plugin is missing from the Claude Agent SDK init message

**Applies to:** the Claude Agent SDK in TypeScript and Python, for local plugins passed through the `plugins` option.

**Symptom:** The session runs, but a plugin (a directory that supplies skills, agents, hooks or MCP servers) isn't named in the `plugins` list of the init message, the system message whose subtype is `init`.

**Start here:** Read the `plugin_errors` field of that same init message. It gives the reason the plugin didn't load. After reading it, work through the four checks below.

1. **Is the path aimed at the plugin root?** The root is the parent of `skills/`, `agents/`, `hooks/`, `commands/`, or `.claude-plugin/`. For a plugin stored in `./my-plugin`, the `path` should be `./my-plugin`, not `./my-plugin/skills` and not `./my-plugin/.claude-plugin`.
2. **Does the manifest parse?** A plugin may include a manifest at `.claude-plugin/plugin.json`. The file is optional, because Claude Code discovers components from the directory layout when it is absent. If it is present, make sure its JSON syntax is valid.
3. **Can the directory be read?** Look at the file permissions and confirm that the plugin directory is readable.
4. **Is the directory there at all?** The SDK skips a path that doesn't exist and lets the session continue, so a typo in the path or a folder that was never copied leads to exactly this symptom: a working session with one name absent from `plugins`.

**Confirming the fix:** Run the query again and look for the plugin in the init message's `plugins` list. In TypeScript that list is `message.plugins`, and in Python it is `message.data.get('plugins')`.